**Decision Guide: Which Portfolio Does `/pre-meeting` Analyze?**

Portfolio analytics platforms such as BlackRock Advisor Center read a *saved* portfolio. The `/pre-meeting` skill in Anthropic's Claude for Financial Advisors plugin gives Claude these rules for choosing one.

**Which saved items count as candidates?** Advisors name them, so Claude matches as an advisor would and not by exact string. One whose name isn't the household's is never used without asking, whatever it holds, since another client on the same model can hold the same funds.

**Exactly one current match.** Claude names it and carries on. Nothing is saved, so nothing is asked.

**Nothing saved.** Claude builds one once the advisor agrees to the save.

**Several plausible candidates, or one that predates the review period.** Claude shows each by name and the date it carries, then gives the trade-off: a saved portfolio is a point-in-time artifact showing how things looked then, and today's holdings show how they look now. It asks once, ending with wording like this: "…, save today's holdings to your [platform] library as "[name]" (I can't delete it afterwards, and picking this is your OK to save it), or leave the analytics out of this prep?" An advisor who picks the save is not asked again.

**The advisor picks a saved one.** Claude reads it by its id first and analyzes the holdings exactly as they stand, because re-keying today's positions would overwrite the artifact. The analytics are cited to that portfolio and its date, and it is named in Portfolio Review. The "figures computed on" note lists every account and position left out so that it adds up to the household total, and the stress test carries the same caveat.